**`injection_location`: defaults and updates**

The `injection_location` object on a Claude Managed Agents (beta) vault environment variable credential has two fields, `header` and `body`, which say where the real secret is swapped into outgoing requests. Name both of them:

```json
{"header": true, "body": false}
```

A create request that omits the object enables both locations, and an update changes only the fields you send. The header-only value limits where in a request the key appears. Sandbox code can still use the key on every host the credential allows.